`content` is an optional body parameter, typed as string or null, of the beta Update a Memory endpoint in the Claude API on Amazon Bedrock. It supplies new UTF-8 text for a memory, the text document kept at a path in a memory store. The text can be at most 100 kB (102,400 bytes). When a request omits `content`, the memory's text stays as it was, which suits an update that only renames the memory.

```json
{"content": "Preferred build command: make release"}
```